**Pointing a CLI run at a local, remote, or saved MCP server**

A Model Context Protocol server that runs as a local process is reached over stdio by writing its launch command positionally, as in `node build/index.js`. One that listens over HTTP or SSE is reached by URL, with `--server-url` or as in the first line below. One already saved in a catalog or config file is picked by name with `--server`. All three are ways the MCP Inspector CLI client chooses its server.

```bash
mcp-inspector --cli https://api.example.com/mcp --transport http --method tools/list
mcp-inspector --cli --config ./mcp.json --server myserver --method tools/list
```